**Q: I figure a package's own README is the most trustworthy thing to copy from. So if the Zoom React Native Video SDK README disagrees with the API reference, I should go with the README, right?**

No, the Zoom plugin for Claude advises the opposite. Its React Native Video SDK troubleshooting notes, in the anthropics/knowledge-work-plugins repository, report duplication and quality issues in the package README. The specific case they cite is the README's join example, which includes a duplicated `videoOptions` block. When a README snippet and the typed API reference are inconsistent, the notes recommend trusting the typed API reference.